**Maintaining a table of contents by hand at a coworking chain**

A coworking chain's assistant has dozens of procedure packages, from room booking to mail handling. The developer keeps a handwritten index of them in the system prompt and hesitates to add more, assuming that each package takes up its full length in context.

With Agent Skills, the discovery information comes from each Skill's YAML frontmatter, the metadata block that holds its name and description:

```yaml
---
name: mail-handling
description: Log, store, and forward member parcels. Use when the user mentions deliveries, parcels, or mail forwarding.
---
```

On a supported model such as `claude-haiku-5-5`, Claude loads this metadata at startup and includes it in the system prompt. Until a Skill is triggered, only its name and description occupy context, at about 100 tokens per Skill. The chain can therefore install many Skills without a context penalty.